**Geographic scope of a request: a textbook passage on Claude Models on Google Cloud (Google managed)**

Every call to Claude Models on Google Cloud (Google managed), the offering that Google operates as part of Agent Platform, has a geographic scope. The scope is the set of Google Cloud regions allowed to handle the request, and it is fixed by the region value given to the SDK client at creation time. Three scopes exist, each called an endpoint type.

The widest is the *global* endpoint, selected with `"global"`. It is the recommended type. A request sent there can land in any region that has capacity available, which suits applications that want maximum availability and have flexible data residency.

In the middle sits the *multi-region* endpoint. The value `"us"` confines requests to regions in the United States, and `"eu"` confines them to regions in the European Union. It fits cases where data residency must hold within a broad geography but availability should be higher than a single region gives.

The narrowest is the *regional* endpoint, chosen by naming one region, for example `"us-east5"` or `"europe-west1"`. Requests travel to that region and nowhere else. It exists for single-region data residency and strict compliance mandates, and it serves only Claude Sonnet 4.6 and earlier models.

Narrowing the scope has a price. For Claude 4.5 and later models, both multi-region and regional endpoints cost 10 percent more than global. On regional endpoints, the premium reflects the infrastructure cost of dedicated regional capacity. Pay-as-you-go traffic is accepted by all three types. Provisioned throughput has to be looked up per model: open the model's page from Google Cloud's "Anthropic's Claude on Google Cloud models" page to see which endpoint types offer it.